**Q: I assume the short, recommendation-first format applies to everything, so if I ask Claude for Manufacturing to map my export files I'll have to dig the mapping out of the plan file?**

That format is narrower than you think. The `custom-connector` skill uses it only for a plan or "how do we connect" request. A request to set up, build, map files, test, register or verify a connection, or a question about one system, is answered in full in the reply. When you ask for them, the field mapping onto the dataset's own column names, its transforms and the test results are always in the reply. Setup steps for Tier 1 (vendor MCP) or Tier 2 (community MCP) systems also stay there, because the admin acts on them.